Maya runs the backend for an online plant nursery and has connected it to Claude through an MCP server that uses OAuth. Shoppers who only want to ask which ferns are in stock are told to sign in the moment they add the connector, and many of them give up there.

Lazy authentication, sometimes called mixed auth, fits her case. With it, her MCP server lets Claude connect, list tools and call public tools right away, and sign-in is requested only when Claude calls a tool that needs the person's account. Connecting and listing tools never reach the server's authentication gate, the check in the HTTP handler that refuses protected calls.

Maya splits her tools into two groups. Catalog browsing stays public because it is safe without an identity. Order history becomes protected, and the gate answers a call to it without a token with `401 Unauthorized` and a `WWW-Authenticate` header.